Last month a freelance bookkeeper switched off several Claude connectors to tidy things up. Now she goes to the **Artifacts** page to open an invoice app that a client sees there, and it is missing.

Whether an MCP App shows on that page through a global entry point, a mark on one of the connector's tools, is decided for each user separately. Three things on her own account matter. She must have connected the connector. She must not have turned it off. And the marked tool must not be set to **Blocked** in her permissions. Claude gives no error when one of these fails, so she checks them herself: connect the connector or turn it back on, and change the tool from **Blocked**. A setting of **Needs approval** still allows listing.